`CLAUDE_CODE_PROCESS_WRAPPER`, along with the equivalent `processWrapper` setting, accepts more than a bare path. The value names the corporate launcher that Claude Code starts its own processes through, and any tokens written after that path become the launcher's own arguments:

```
/opt/corp/launcher --profile cc
```

The launcher script has to remove `--profile` and `cc` before it reaches its `exec` call, so that only the Claude Code command remains. The environment variable needs Claude Code v2.1.208 or later and the setting needs v2.1.210 or later. Windows ignores the variable.